# Closed objects in Claude structured outputs

Structured outputs is the Claude API feature that constrains Claude's JSON to a JSON Schema you supply. JSON outputs and strict tool use (`strict: true` on a tool) share the same schema limitations, and one of them makes every object closed: `additionalProperties` must be `false`.

A closed object has a fixed set of keys, so the schema has to name all of them. In a raw schema you name them under `properties`. With an SDK, you name them as fields of the class or schema that you pass in. Claude can return those keys and no others.

The extreme case is an object that names nothing:

```json
{
  "type": "object",
  "properties": {},
  "additionalProperties": false
}
```

The API accepts this schema, and it also accepts an object that omits `properties`. No error warns you, yet the only value Claude can produce for such an object is `{}`.

Some data has keys that nobody can name ahead of time. A glossary extracted from a lecture transcript is one case, because the terms depend on the lecture. Represent that data as an array, and turn each would-be key into a value inside a closed item:

```json
{
  "type": "array",
  "items": {
    "type": "object",
    "properties": {
      "key": { "type": "string" },
      "value": { "type": "string" }
    },
    "required": ["key", "value"],
    "additionalProperties": false
  }
}
```

Each glossary term goes in `key` and its definition goes in `value`. The schema lists only those two names, while the number of entries stays open. Your own code can rebuild a dictionary from the array afterward.

Some structured outputs rules and limits differ on Claude 5.5 and earlier models.